Imagine a harness that attaches `output_config.task_budget.remaining` to each Claude API call it makes. Its request for a server-written summary fails with a 400. Stripping the field from that one call gets the summary, but any later call that holds both the field and the signed `compaction` block fails with a 400 too. The harness has to omit the field from the summarizing call and from all calls carrying the block, a rule of on-demand compaction (beta `compact-2026-09-04`).